**One-shot and multi-shot prompting**

One-shot prompting and multi-shot prompting are names for putting examples into a prompt for Claude. Each example is a sample input paired with the output you would want for it, and together the pairs guide Claude's responses to real inputs. Among prompt engineering techniques, providing examples in this way ranks as one of the most effective.